**Picking the wrong logo file on a live app**

Suppose a developer uploads last year's logo to a live Linked billing app by mistake. If the organization is invoiced by Anthropic for API usage and purchases no prepaid credits, the upload is already saved, because the Claude Console asks for no confirmation. Removing the logo would be saved just as directly, as is any edit committed with **Save changes**. This is how live apps behave under invoiced billing in the Claude Platform OAuth beta.